The HubSpot CRM v4 association batch endpoints live under `/crm/v4/associations/{from}/{to}/batch/` and work on links between records in bulk, each through a `POST` with an `inputs` array. The HubSpot plugin's API reference in `anthropics/claude-tag-plugins` gives `batch/read` a maximum of 1000 and `batch/create` a maximum of 2000. In `batch/archive`, the `to` field is an array of IDs, whereas in `batch/create` it is a single object.

```
POST /crm/v4/associations/{from}/{to}/batch/read
Body: {inputs:[{id}]}

POST /crm/v4/associations/{from}/{to}/batch/create
Body: {inputs:[{from:{id}, to:{id}, types:[...]}]}

POST /crm/v4/associations/{from}/{to}/batch/archive
Body: {inputs:[{from:{id}, to:[{id}]}]}
```